MSYS2 programs do not start under the experimental MXC backend of the Anthropic Sandbox Runtime (srt) on Windows. Anything built on the MSYS2 runtime (`msys-2.0.dll`) crashes at startup with `0xC0000005` inside a BaseContainer, the container in which this backend runs commands, and Windows writes no crash record for it. That covers Git Bash (`bash.exe`, `sh.exe`), the Unix tools in Git for Windows' `usr\bin`, and git hooks or aliases that run through `sh`. Native `git.exe` works. Use cmd or PowerShell as the shell with this backend.